**Install command for the Claude C# SDK?**

Run this for the project that will call Claude:

```bash
dotnet add package Anthropic
```

That adds the Anthropic SDK for C#, the library that gives C# applications access to the Claude API. The SDK needs .NET Standard 2.0 or later. The `Anthropic` package is the official SDK as of version 10 and up; versions 3.X and below belonged to the tryAGI community-built SDK, which is now published as `tryAGI.Anthropic`. With the package installed, add `using Anthropic;` and create a client with `AnthropicClient client = new();`.